**The outage is fixed and I'm about to switch our auto-disabled Claude Managed Agents webhook endpoint back on. Should I scale up first for the flood of backlogged events?**

No flood is coming. You can re-enable the endpoint from the Console whichever of the three auto-disable triggers fired: a `3xx` redirect response, a URL that resolved to a non-public IP, or a sustained period of delivery failures. What you don't get back are the events emitted while the endpoint was disabled, because Anthropic does not replay them.

Spend the preparation on catching up instead. List or fetch the sessions, vaults and other resources you track, and bring your records in line with their current state. Check `disabled_reason` too, so you know the actual cause has been fixed before you re-enable.